# Reading two templates: Daily Legal Brief and Topic Brief

In Anthropic's anthropics/knowledge-work-plugins repository, the legal plugin's `/brief` skill defines an output template for each mode. The daily and topic templates both have seven headings, but they organize different material.

The Daily Legal Brief, produced by `/brief daily`, opens with Urgent / Action Required, whose items are sorted by urgency. Contract Pipeline follows with three lines: Awaiting Your Review, Pending Counterparty Response and Approaching Deadlines. New Requests gathers what has arrived since the last brief. The remaining headings are Calendar Today, Team Activity, This Week's Deadlines and Sources Not Available.

Much of this template concerns dates, and so does the daily calendar check. If a calendar is connected, the skill has Claude look for meetings today that need legal prep (board meetings, deal reviews, vendor calls), for contract expirations, filing deadlines and response deadlines falling this week, and for recurring legal team syncs.

The Topic Brief, produced by `/brief topic [query]`, is arranged around a single question. It begins with Summary, a 2-3 sentence executive summary, and then Background. Current State sets out the organization's current position or approach, based on available documents. Key Considerations and Internal Precedent come next, then Gaps, and Recommended Next Steps closes the brief.

Both templates reserve a place for what could not be checked. In the daily template it is Sources Not Available, which lists sources that were not connected or returned errors. In the topic template it is Gaps, which covers missing information as well as unavailable sources.